**SSE ping events carry no content. Is it fine for our gateway to hold them back and just send the real output to Claude Desktop?**

No. An LLM gateway for Claude Desktop on 3P (third-party) must stream responses through without buffering, and that includes the provider's SSE `ping` events. The requirement affects compaction of long conversations and Auto mode verdicts.

Compaction shows why the pings matter. The summary request that compacts a conversation carries the whole conversation, and while the provider works on it, pings can be the only bytes on the connection. If a proxy buffers them, the session sees no bytes, and each attempt fails after about five minutes, or later if you raised `inferenceStreamIdleTimeoutSec`.